Editors at a museum use a Claude API tool to draft exhibit labels from curators' research notes. Before anything is printed, someone has to check each date and name, and today that means rereading all the notes to find where a statement came from.

Asking Claude to cite quotes and sources for each of its claims makes the draft auditable. Verification with citations is one of Anthropic's basic strategies for minimizing hallucinations, the term for generated text that is factually incorrect or inconsistent with the provided context. The developer adds an instruction to the prompt:

```text
<documents>
{{DOCUMENTS}}
</documents>

Write the exhibit label. For each claim, cite the direct quote that supports it and name the document it comes from.
```

An editor can then compare each sentence with its quote and look that quote up in the named document. Important details still deserve this human check, since hallucinations are not eliminated entirely.